**API update vs. edit in claude.ai on the same Claude Tag Bundle: which takes priority?**

Whichever change comes later wins. Neither route has priority when a Claude Tag Bundle's GitHub repository lists are changed both through the Claude Tag API (beta, Claude Enterprise organizations only) and by people in claude.ai.

Suppose your job reads a Bundle's write access list, `repositories`, and an admin then adds `acme/web` in claude.ai. If your job next sends that list without `acme/web`, the repository is removed, because an update replaces each list that you send and yours came last. The order can also run the other way: when a person edits the list in claude.ai after your update, their edit is the one that stands. Read the lists shortly before you update them so that you see recent manual edits.